During code review, Marta notices that a teammate bundled every configuration value into the company's fitness-class phone app, so that the app could prepare Zoom meeting joins by itself. She asks whether one of those values belongs there at all. It does not. The Zoom plugin in Anthropic's knowledge-work-plugins repository states in its Meeting SDK reference: "Never expose `ZOOM_SDK_SECRET` in frontend/mobile clients."

`ZOOM_SDK_SECRET` is the secret that generates Meeting SDK signatures, taken from the app's credentials in Zoom Marketplace. The warning covers browser frontends as well as mobile apps. The same reference says that the generated signature, `MEETING_SDK_JWT`, should be made server-side and kept short-lived. Marta's fix follows both rules: the secret comes out of the phone app, and signing moves to the server.